A bakery manager asks for previews of eight new social posts, and when the message arrives, every picture is a gray box labeled "Show Image." She wants to know whether the designs were lost.

The social-content-engine skill in Anthropic's small-business plugin traces this symptom to the preview links. According to the skill, Canva's autofill response, the reply to a request that fills in a template, returns short-lived, authenticated CDN URLs from `design.canva.ai`. They expire within minutes. If Claude embeds one as a markdown image, like this:

```
![Hero 1](https://design.canva.ai/xxx)
```

it renders as a broken gray "Show Image" placeholder by the time the message is shown, because the URL expired before render. The skill's instruction is never to re-embed these URLs; one of its alternatives is a permanent URL obtained through `POST /exports`.